A platform engineer cleaning up after a migration tries to remove a cloud bucket that her company registered with Anthropic. The call returns HTTP 400, and she wants to know whether anything was erased.

In the Claude API's beta External Storage endpoints, which manage buckets in an organization's own cloud account, `external_storage_in_use` means the storage is `active` or `draining`, so this delete didn't erase it. The error's message says what to do next.

The `draining` case needs care, because the refused delete may have started a removal that can't be undone. To find out, she fetches the storage and reads `status.removal_started`:

```
GET /v1/organizations/external_storage/{external_storage_id}
```

If that value is true, she finishes the removal by deleting again later:

```
DELETE /v1/organizations/external_storage/{external_storage_id}
```